**Q: If moving our homepage to a subdomain causes trouble for Sign in with Claude, we can just revert, can't we?**

Reverting won't help. On a live OAuth app, adding, removing, or changing the homepage's hostname limits sign-in to test users until Anthropic approves it, and switching back to the old hostname doesn't lift that limit. Subdomains count, and so does `www.`: going from `example.com` to `app.example.com` or `www.example.com` is a hostname change.

Settle on the final hostname before you publish. Two cases work differently in this beta service: changes need no review if Anthropic invoices your organization, and members of an organization-only app can sign in during a change's review.